**Per-model usage in TypeScript Agent SDK result messages**

When a result message arrives in the Claude Agent SDK for TypeScript, it brings usage broken out by model. Each entry always has numeric values for `inputTokens`, `outputTokens`, `cacheReadInputTokens`, `cacheCreationInputTokens`, `webSearchRequests`, `costUSD`, `contextWindow` and `maxOutputTokens`. The dollar figure in `costUSD` is only a client-side estimate. These entries have the type `ModelUsage`.

```typescript
function summarize(usage: ModelUsage) {
  console.log(usage.inputTokens, usage.outputTokens);
  console.log("estimated cost:", usage.costUSD);
}
```